The `/draft-response` skill in Anthropic's customer-support plugin adjusts a reply's tone by relationship stage. It counts a customer as new at 0-3 months and writes to them more formally and professionally, adding context and explanation rather than assuming knowledge, and proactively offering help and resources. An established customer, at 3+ months, gets a warm and collaborative tone that is more direct and efficient, can reference shared history, and shows awareness of their goals and priorities.